Hana builds an agent that reviews structural calculations for an engineering firm, and she wants it to put more work into every answer than it would by default.

In the Anthropic Terraform provider, the `anthropic_beta_bedrock_agent` resource (a Managed Agents agent running on Amazon Bedrock) offers an optional `effort` attribute inside `model`. It sets how hard Claude works on each inference call. The level is chosen by naming one of five nested attributes: `low`, `medium`, `high`, `xhigh` or `max`. None of them has fields of its own, so the chosen one is written as an empty object:

```terraform
model = {
  id     = "us.anthropic.claude-sonnet-5-5"
  effort = { high = {} }
}
```

Had Hana left `effort` out when creating the agent, the model's default level would apply, if the model has one.